Tomasz promotes concerts for a mid-sized music venue. He suspects that some of his ads reach the wrong crowds or appear in spots that do little for ticket sales, and he wants an analysis before he touches any settings himself.

The skill that addresses this is `facebook-ads-audience-placements`, part of the Facebook Ads Optimizer - Automations.app plugin in the Claude marketplace. By its listing, the skill analyzes three things in Meta advertising: ad-set audiences (who each ad set is aimed at), Advantage+ controls, and placement breakdowns (results split by where the ads appeared).

Two limits come with it. The skill does not propose sensitive targeting, and it does not change campaigns. Tomasz can therefore use it to examine his audiences and placements, while any edit to the concert campaigns remains his own to make.